**Worked example: one incident, one temporary spend cap**

At 02:10 a database outage pages an engineer, `user_01AbCdEfGh`, whose organization is on Claude Enterprise. The Spend Limits API, available to Claude Enterprise organizations and not to Claude Console organizations, lets an administrator's script lift her cap while she works and lower it afterward. The script uses the beta namespace of the Python SDK and an Enterprise Admin API key with `read:spend_limits` and `write:spend_limits`.

*02:12, the gate.* The script first asks the incident management system whether the incident ID is live and whether she is assigned to it. Without that confirmation it changes nothing.

*02:13, the snapshot.* Her current monthly cap is read and saved, since the rollback depends on it:

```python
import anthropic

client = anthropic.Anthropic()

effective_limits = client.beta.organization.spend_limits.effective.list(
    user_ids=["user_01AbCdEfGh"], period=["monthly"]
)

for effective_limit in effective_limits:
    scope = effective_limit.scope
    if scope.type == "user":
        amount = effective_limit.amount or "unlimited"
        print(f"{scope.user_id}: {effective_limit.period_to_date_spend} of {amount}")
```

*02:14, the raise.* A per-user override, meaning a cap that applies to her alone, is written:

```python
spend_limit = client.beta.organization.spend_limits.set(
    scope={"type": "user", "user_id": "user_01AbCdEfGh"},
    amount="500000",
    period="monthly",
)

print(spend_limit.id, spend_limit.amount)
```

The `amount` is a decimal string in minor units. Where the minor unit is the cent, `"500000"` means $5,000.

*06:40, the rollback.* The incident system marks the incident closed, and the script takes one of two paths. If she already had her own override at 02:13, it restores the saved limit. If she had none and was inheriting her cap, it removes the temporary override with `DELETE /v1/organizations/spend_limits/{spend_limit_id}`.